**Order of operations for Zoom Probe SDK diagnostics**

Initialization comes first and staged diagnostics come second: that is the lifecycle pattern that the `zoom/probesdk-web` sample shows for the Zoom Probe SDK. The finding is recorded in the sample validation notes belonging to the Probe SDK skill of the Zoom plugin for Claude, a partner-built plugin in anthropics/knowledge-work-plugins. The name of the thing initialized in that first step, before any diagnostic stage begins, is `Prober`.